**The `/v1/tunnels` path under ZDR and HIPAA**

`/v1/tunnels` appears as the applicable endpoint in the data handling status of MCP tunnels on Claude Platform. Two results attach to it: not eligible for zero data retention (ZDR), and not eligible for HIPAA. MCP tunnels are the research preview feature that joins a workspace to private Model Context Protocol (MCP) servers so that the Messages API or Claude Managed Agents can call them.